After a Java application runs a tool that Claude requested, the output has to travel back as a tool result that carries the ID of the original call. In the beta message types of the Anthropic Java SDK, a plain Java result object can be handed directly to the result builder. The method that accepts it is `contentAsJson(Object)` on `BetaToolResultBlockParam.Builder`, and the finished value is wrapped with `BetaContentBlockParam.ofToolResult`.

```java
static BetaContentBlockParam toResult(BetaToolUseBlock toolUseBlock, Object result) {
    BetaToolResultBlockParam toolResult = BetaToolResultBlockParam.builder()
        .toolUseId(toolUseBlock.id())
        .contentAsJson(result)
        .build();
    return BetaContentBlockParam.ofToolResult(toolResult);
}
```